**I'm new to Google OAuth. Which client type do I create so Claude Desktop on 3P users can sign in with Google, and what redirect URI goes in it?**

Create a desktop client and add no redirect URI at all. In the Google Cloud Console, open **APIs & Services → Credentials**, choose **Create credentials → OAuth client ID**, and set the application type to **Desktop app**. Google generates a **Client ID**, which ends in `.apps.googleusercontent.com`, and a **Client secret**. Record both, because they go into the managed configuration for the in-app Google sign-in to Google Cloud's Agent Platform (formerly Vertex AI). Redirect URIs are unnecessary because Desktop-app clients automatically permit loopback redirects of the form `http://127.0.0.1:<port>`.